Microsoft Foundry supports Claude's token counting feature through the Messages API, and the support extends to all models. Token counting tells a developer how many input tokens a message holds before it is sent, which helps with managing rate limits and costs, routing between models, and fitting a prompt to a target length. Its status on Microsoft Foundry is "Available," the same as on the Claude API.